Chats and sessions outside any project can be included when Claude usage and cost are reported by tag, alongside the projects themselves. A cost code is one example of a tag to break the figures down by. Only eligible Claude Enterprise organizations had this option when it appeared in beta on December 16, 2026, as part of the Usage and Cost Analytics API.